A timestamp in the cached context is one of the best practices for speculative prompt caching on the Claude API, the pattern that warms the prompt cache while a user types. It prevents unwanted cache sharing across sessions or runs. The Claude Cookbook's Python recipe writes the current time into the text block that carries `cache_control`, builds that message once, and reuses it for both the warm-up and the real request. Here `large_context` is the text to cache.

```python
import datetime

now = datetime.datetime.now().strftime("%Y-%m-%d %H:%M:%S")
block = {
    "type": "text",
    "text": f"Current time: {now}\n{large_context}",
    "cache_control": {"type": "ephemeral"},
}
```